**While debugging Claude Code traces, I can see that a tool ran but not what it returned. Can I capture the output?**

Yes. Tool content is left out of trace spans by default, and `OTEL_LOG_TOOL_CONTENT=1` includes it. Claude Code then adds a `tool.output` span event to the `claude_code.tool` span. That event can contain raw file contents, Bash command output, and results from MCP tools, WebFetch and WebSearch. Each attribute is truncated at the content limit, which is 60 KB by default. This variable is not the only route, though: tool content also reaches spans through the `new_context` attribute, and the condition that enables it differs per span. Configure your telemetry backend to filter or redact these attributes as needed.